Someone who keeps payroll and people data in a Gusto account and wants to query or analyze it with Claude needs a connection between the two. The Claude marketplace on claude.com lists a plugin for this purpose. It links Claude to the user's account so that both kinds of data, payroll and people, become available for questions and analysis. The plugin shares the name of the service it connects to: Gusto.